**Extended thinking on the Claude API: what it is and where it runs**

Extended thinking is a Claude API setting that gives the model a fixed allowance of tokens for reasoning. A request turns it on with the thinking type `"enabled"` and sizes the allowance with `budget_tokens`. The setting is deprecated and belongs to earlier models. Its remaining purpose is to cover cases where adaptive thinking isn't available. Migrating away from it means taking each request that sets `budget_tokens` and moving it to adaptive thinking and effort.

Five models support it:

- `claude-mythos-preview`
- `claude-haiku-4-5-20251001`
- `claude-opus-4-6`
- `claude-sonnet-4-6`
- `claude-opus-4-5-20251101`

The feature is stable on the Claude API, on Amazon Bedrock (bedrock-runtime included), on Claude Platform on AWS, on Microsoft Foundry, and on Claude Models on Google Cloud in both the Anthropic managed and Google managed forms.

A model that has no extended thinking rejects the request with a 400 `invalid_request_error`:

```text
"thinking.type.enabled" is not supported for this model. Use "thinking.type.adaptive" and "output_config.effort" to control thinking behavior.
```

The message names its own remedy: the request should use adaptive thinking and control behavior through `output_config.effort`.

On models that accept the setting, the budget is the control for how deeply the model thinks. A developer who adjusts effort and sees no difference in the thinking should adjust `budget_tokens`. Claude Opus 4.5 uses both controls: effort shapes the entire response and operates together with the budget. The budget has a floor of 1,024 tokens, and anything smaller is refused with a 400 `invalid_request_error` reading `thinking.enabled.budget_tokens: Input should be greater than or equal to 1024`.